When a tool call in Claude Code gets blocked, triggers a prompt, or is sent back, that intervention can be seen in OpenTelemetry data as of release 2.1.307. It does not matter whether the cause was the sandbox, a hook, a safety check, auto mode or a permission rule: each affected call produces an event. The name of that event is `claude_code.safety_event`.